Cyclists ask a route-planning assistant whether a mountain pass is open, and the developer knows exactly which road-authority page holds the answer. The agent tries that address, and the page never loads. The tool's error reads `url_not_in_prior_context`.

That error comes from `web_fetch`, the tool that retrieves web pages in self-hosted Claude Managed Agents. The tool doesn't accept every address: it fetches only URLs that come from certain sources.

The fix belongs in the client application. It sends the URL inside a user message, for example by adding the road-authority link to the cyclist's question before passing it to the session. If the fetch fails even then, the developer checks whether the page redirects to another site and, if so, has the client send the final URL.